Fullscreen rendering, a research preview, is the default starting renderer for Claude Code sessions that fetch feature flags from Anthropic when you first used Claude Code on or after May 6, 2026. An earlier first use means starting in the classic renderer. This rule decides only when nothing ranks higher: no renderer environment variable, no failed fullscreen start on the machine, no iTerm2 `tmux -CC` mode or SSH connection to Windows, and no saved `tui` setting. Screen reader mode and attached background sessions follow their own rules.